**Worked example: a TODO report in TypeScript with the Claude Agent SDK**

The goal is a console report of every TODO comment in a repository, with its author where git knows one. The program sends one prompt with a JSON Schema attached through `outputFormat`.

```typescript
import { query } from "@anthropic-ai/claude-agent-sdk";

const todoSchema = {
  type: "object",
  properties: {
    todos: {
      type: "array",
      items: {
        type: "object",
        properties: {
          text: { type: "string" },
          file: { type: "string" },
          line: { type: "number" },
          author: { type: "string" },
          date: { type: "string" }
        },
        required: ["text", "file", "line"]
      }
    },
    total_count: { type: "number" }
  },
  required: ["todos", "total_count"]
};

try {
  for await (const message of query({
    prompt: "Find all TODO comments in this codebase and identify who added them",
    options: { outputFormat: { type: "json_schema", schema: todoSchema } }
  })) {
    if (message.type === "result" && message.subtype === "success" && !message.is_error && message.structured_output) {
      const data = message.structured_output as { total_count: number; todos: Array<{ file: string; line: number; text: string; author?: string; date?: string }> };
      console.log(`Found ${data.total_count} TODOs`);
      data.todos.forEach((todo) => {
        console.log(`${todo.file}:${todo.line} - ${todo.text}`);
        if (todo.author) {
          console.log(`  Added by ${todo.author} on ${todo.date}`);
        }
      });
    }
  }
} catch (error) {
  console.error(`Session ended with an error: ${error}`);
}
```

While the loop runs, the agent finds the comments with Grep and gets blame details by running git through Bash. Its answer arrives as one object.

Four conditions guard the read: the message is a `result`, its subtype is `success`, `is_error` is false, and `structured_output` is present. Once they hold, `total_count` and `todos` are there, as are `text`, `file` and `line` on each item, because the schema requires them. `author` and `date` are not required, and the agent drops optional fields it cannot fill, so `if (todo.author)` comes before the line that prints them.

The `try`/`catch` handles failed runs. A single-shot `query()` first yields an error result, for example `error_max_structured_output_retries`, and then throws.